**The unified Claude experience and embedded-site tests**

The unified Claude experience combines chat and Cowork. Testing an MCP App's embedded website with a custom connector (one added by URL) takes place in Claude on the web, in a conversation with this experience. An account whose message box offers a choice of **Chat** or **Cowork** doesn't have it. On Team and Enterprise plans, an Owner or Primary Owner controls it through the **Chat and Cowork unified** setting in **Organization settings > Capabilities**. Embedded sites for custom connectors are also limited to certain organizations and conversations.